Usage and Cost Analytics API is the name of the Claude API that gives programs a report of token usage and cost. It is not tied to one organization type. A Claude Console organization, where teams build with the Claude API, can use it, and so can a Claude Enterprise organization, where people work in Claude apps such as claude.ai. A program gets an admin credential, an Admin API key or token, before calling it.